Marisol runs a two-person company that sells greenhouse scheduling software. All she has for Claude users is a set of written steps for planning a planting season, and she wonders whether that is too little to ship.

What developers build for people who use Claude is a plugin, and a plugin can package any combination of these pieces:

- An MCP connector, which gives Claude access to the developer's product
- Skills, which teach Claude the developer's workflows
- Commands and agents
- Interactive UI on the connector

No particular combination is required. A Claude plugin with only skills is complete, and so is one with only a connector. Marisol can turn her planning steps into skills and ship a plugin that contains nothing else. A company that wants Claude to reach its product can likewise ship a plugin holding just the connector.